Cheaper per task at every effort level but lower in score: that was Anthropic's result for Claude Fable 5.2 against Claude Fable 5.1 on a research benchmark. Coding went another way. There, a newer version in the same family always solved at least as many tasks, and it usually lowered the cost per solved task. The exceptions paid more per solved task for more solved tasks on SWE-bench Pro problems, and they were Claude Opus 4.8 to Claude Opus 5 and Claude Fable 5.1 to Claude Fable 5.2 at `high` effort.